A dog-grooming salon's scheduling helper has a small bug. When Claude asks for its saved notes, the code lists the folder correctly, then generates a fresh random identifier for the reply, so nothing ties the answer to the question.

The memory tool expects the application to answer each call with a `tool_result` block, and that block's `tool_use_id` must be the `id` from Claude's `tool_use` block. The developer copies the value across unchanged. If Claude's `view` request had the `id` `toolu_01C4D5E6F7G8H9I0J1K2L3M4`, the reply is:

```json
{
  "type": "tool_result",
  "tool_use_id": "toolu_01C4D5E6F7G8H9I0J1K2L3M4",
  "content": "Here're the files and directories up to 2 levels deep in /memories, excluding hidden items and node_modules:\n4.0K\t/memories\n1.5K\t/memories/customer_service_guidelines.xml\n2.0K\t/memories/refund_policies.xml"
}
```

In Anthropic's example, `content` is a text string. It holds a directory listing when Claude viewed a directory, as above, and the file's contents when Claude viewed a file.